**`client.beta.organization.workspaces`: create, retrieve, update and list (Anthropic TypeScript SDK, beta)**

The beta resource `client.beta.organization.workspaces` in the Anthropic TypeScript SDK manages an organization's workspaces. `create` makes one with POST `/v1/organizations/workspaces`. `retrieve` reads one with GET `/v1/organizations/workspaces/{workspace_id}`, and `update` changes one with POST to that path; both take the workspace ID first. These three methods return `BetaWorkspace`. `list` sends GET `/v1/organizations/workspaces` and returns `BetaWorkspacesPage`.

```ts
client.beta.organization.workspaces.create({ ...params })                // BetaWorkspace
client.beta.organization.workspaces.retrieve(workspaceID, { ...params }) // BetaWorkspace
client.beta.organization.workspaces.update(workspaceID, { ...params })   // BetaWorkspace
client.beta.organization.workspaces.list({ ...params })                  // BetaWorkspacesPage
```